The virtual display in Claude's computer use environment is an X11 display server that uses Xvfb. It renders the desktop that reaches Claude as screenshots and that Claude's mouse and keyboard actions control. A separate part, the desktop environment, is a lightweight UI running on Linux, with Mutter as window manager and Tint2 as panel. Its purpose is to give Claude a consistent graphical interface. Both belong to the sandbox that the computer use tool needs, alongside applications, tool implementations and the agent loop.